The Wyndham Hotels and Resorts plugin, according to its listing in the Claude marketplace, is intended for planning trips such as a family vacation, a business stay or a road trip. Its listing also states that users can explore thousands of hotels located in more than 95 countries, all through natural conversation with Claude.